`no remote policy applied` is what the line of Claude Code's "Remote managed settings failed to load" warning reads when there are no cached settings to apply. In that case Claude Code runs the session without server-managed settings. Two example situations lead here: the machine hasn't fetched the settings yet, or it last fetched them more than 24 hours ago.